Some Messages API capabilities show up in a Swift app that uses Claude through Apple's framework, and others never do. The deciding test is expressibility: Apple's protocol either has a way to represent the feature, in which case the app can use it, or it has none, in which case the feature is missing. The protocol in question is the Foundation Models provider protocol, and the beta package bound by it is Claude for Foundation Models, which is not a general-purpose Messages API client.